A postdoc in an immunology lab has gene expression measured cell by cell from several experiments. She wants to apply deep learning models to it but doesn't know which model fits or how to set one up. The scvi-tools skill in Anthropic's Bio-Research plugin is written for that need. It lives in the GitHub repository anthropics/knowledge-work-plugins, in the file `bio-research/skills/scvi-tools/SKILL.md`, and gives guidance for deep learning-based single-cell analysis with scvi-tools, which the skill describes as "the leading framework for probabilistic models in single-cell genomics."

To get the skill, she uses the Bio-Research plugin with Cowork or installs it directly in Claude Code. The plugin packages 11 MCP server integrations and 5 analysis skills for life science researchers. Inside the scvi-tools skill she finds a model selection table, workflow reference files and command-line scripts.